Up to four related questions at once, with two to four concrete options apiece, is the format in which a user meets decisions while Claude builds an eval through the `claude-api` skill's `/claude-api build-eval` command. A user whose answer is missing from a list can type it freely. Claude writes no "Other" entry for that purpose, because the `AskUserQuestion` tool that displays the questions supplies one on its own.